**Conversation: one IAM role, two ways of calling Claude in Amazon Bedrock**

*Priya administers AWS. Tomas writes scripts that call Claude in Amazon Bedrock, the Messages API on the `bedrock-mantle` endpoint.*

**Tomas:** What exactly is in the role that I assume?

**Priya:** It is an IAM role scoped to our Claude models. Its trust policy names our OIDC provider, and SAML or AWS Identity Center would have been accepted there too. Its permissions policy grants `bedrock-mantle:CreateInference`, and only on the model ARNs that we allow.

**Tomas:** One of my tools can't sign requests. Is that grant enough for a bearer token?

**Priya:** No. The identity whose permissions the token carries needs `bedrock-mantle:CallWithBearerToken` as well as `bedrock-mantle:CreateInference`. That holds for short-term tokens and for long-term ones.

**Tomas:** Once I have the token, what changes in a direct HTTP request?

**Priya:** You stop signing and send the token in a header. Use `x-api-key`, or write it like this:

```text
Authorization: Bearer <token>
```

Everything that belongs to signing comes out, such as the `x-amz-security-token` header. If you test with cURL, remove `--aws-sigv4` and `-u`.

**Tomas:** That sounds simpler. Should I move my other scripts to tokens?

**Priya:** Keep signing wherever you can. There are three paths: a Bedrock service role, which is the recommended one, IAM assumed roles like yours, and bearer tokens. AWS recommends signing with temporary AWS credentials whenever possible, which puts tokens at the bottom of that list.